Someone switching from Claude Opus 4.8 to Claude Opus 5 on the Claude API replaces `claude-opus-4-8` with the shorter `claude-opus-5`. The new ID has one number where the old has two, and `claude-sonnet-5` is shorter than `claude-sonnet-4-6` in the same way. Claude Opus 5 and Claude Sonnet 5 are major-version releases. In the dateless ID format of the Claude 4.6 generation and later, such releases omit the minor segment, which IDs like `claude-opus-4-6` and `claude-opus-4-7` keep.